**I'm simulating Claude prompt-cache hits from access-log times. Do I measure the expiry window from when the entry was first written?**

No. Measure from the immediately preceding request, because every cache read refreshes the entry. Sort the timestamps, then score a hit whenever the gap to the previous request is less than or equal to the TTL (the entry's time to live). In Python:

```python
def count_hits(timestamps, ttl_seconds):
    ts = sorted(timestamps)  # seconds
    return sum(
        1 for prev, cur in zip(ts, ts[1:])
        if cur - prev <= ttl_seconds
    )
```

A gap exactly equal to the TTL counts as a hit. Counting from the first write would mark a steady stream of closely spaced requests as expired even though the reads kept the entry alive. The result is an estimate for use when `usage` data is missing.